`enable_advisor_tool` turns on a server-side advisor in the computer-use-best-practices demo from Anthropic's anthropics/claude-quickstarts repository. It is `false` by default. Once enabled, the executor model, meaning the model that carries out the task, can consult a second model mid-generation. The `advisor_model` field names that second model, and Opus is its default. The demo's README lists the advisor tool as a first-party-only beta feature. A TOML file that `CU_CONFIG` points at can enable it:

```toml
enable_advisor_tool = true
```